The `custom-connector` skill in the Claude for Manufacturing plugin puts the vendor's and publisher's own documentation first when Claude researches how to reach a plant system. A technical specific such as auth method, paging, endpoint names or rate limits stays "unknown" if no official source in the run states it. A community README that contradicts the vendor is reported as a contradiction and left unresolved. Claude is also told never to give a link the run did not open, and to label every effort estimate "provisional" along with what it assumes.